**Q: Our analysts are buried in dashboard requests from people who can't code. How did Chronograph deal with that using Claude?**

Chronograph, a private equity portfolio monitoring company that uses Claude Enterprise, lets non-technical teams build real-time dashboards themselves. Anthropic's case study says they do it through Claude Artifacts and shared prompts that understand business systems and data relationships, and that this eliminated Analytics team bottlenecks.

Connected systems are the other part of the picture. HubSpot, Notion, Gmail and Google Calendar were previously siloed at Chronograph, and they now work together through Claude's MCP integrations. MCP stands for Model Context Protocol, which connects multiple business systems.